**The shared instructions I pass to Claude Code subagents with `--append-subagent-system-prompt` have grown to a couple of pages, and my command line is a mess. Can they live somewhere else?**

Save the text to a file and switch to `--append-subagent-system-prompt-file`, which takes the file's path:

```bash
claude -p --append-subagent-system-prompt-file ./subagent-rules.txt "Review my changes"
```

This is the file-based alternative to the inline flag, which in non-interactive mode appends text to the end of every subagent's system prompt, nested subagents included. A forked subagent is the exception, because it reuses the conversation's own prompt.

The two flags have different minimum versions. The file flag needs Claude Code v2.1.261 or later, while the inline `--append-subagent-system-prompt` works from v2.1.205.